An administrator serving Claude Desktop from a Claude apps gateway can change the model picker so that it presents just the 1M context window option, the model's `[1m]` variant. The change depends on members running Claude Desktop 2.31226.0 or later. It is made in the matching policy's `desktop` block, where Claude Desktop settings are written in `gateway.yaml`, by adding `modelPrefer1mContext: true`.